**Q: Did Anthropic launch its Claude reseller program worldwide?**

No. When Anthropic announced the reseller program for the Claude Partner Network, it launched the program first in two countries, Japan and Korea, with nine initial partners. Five of those partners were Japanese and four were Korean. The Claude Partner Network is what Anthropic built to help partners develop a Claude practice and to help customers find qualified partners. The reseller program added a route in which a partner sells Claude to its own customers and holds the commercial relationship. Anthropic said in the announcement that it would add more partners and countries in the coming months.